Every chat with a public library's catalog assistant begins by sending the Claude API an identical, lengthy set of tool definitions: search holdings, place a hold, renew a loan, book a study room and many more. The list is fixed, and the library pays for those tokens on thousands of requests.

Prompt caching on Claude Platform suits this case, where the tool list is large but stable. The developer caches the tool definitions once, and later requests reuse that cached prefix, which lowers what the library pays for those tokens.

The saving is in cost only. The definitions occupy as many tokens in the context window after caching as before, so prompt caching will not help if conversations are running out of room. To keep definitions out of the window, the library would use tool search, which loads them only when Claude asks.